`memory_20250818` is the tool type that turns on the memory tool in the Claude API, which lets Claude keep notes in files outside the conversation. An agent enables it by including this entry, shown in Python, in the tools list of its requests:

```python
{"type": "memory_20250818", "name": "memory"}
```

Nothing else is required in the request. The memory tool differs from a tool you define yourself in that it takes no input schema, and it needs no beta header. Your code still has to carry out the commands that Claude sends.